**Q: I run a partner program and recall that Google Cloud certified something like 15,000 partner reps through Yoodli. Do I have that right?**

Yes. According to Anthropic's case study on Yoodli, Google Cloud used the platform to certify over 15,000 partner reps globally. Yoodli is an experiential learning platform, built on Claude, in which people rehearse high-stakes conversations against AI personas that listen, push back and stay in character. The case study says this scaled a program that would have been extremely difficult to run with traditional coaching alone. The figure counts partner reps specifically, and it is separate from the Snowflake result in the same case study, which covers more than 3,000 sales reps.